**Decision guide: can this aia-generation assessment move from DRAFT to APPROVED?**

The header of the default AI impact assessment (AIA) template in the aia-generation skill (ai-governance-legal plugin, anthropics/claude-for-legal) carries a status of DRAFT or APPROVED. It sits under a role-dependent work-product header, alongside the preparer, date, system owner, AI governance reviewer, governance tier (Standard, Elevated or High) and track (Fast track or Full assessment). These questions bear on changing that status.

**Is any policy commitment rated 🟡, 🟠 or 🔴 in Section 7?** If so, the policy needs an update before deployment or the design has to change. Flagging the mismatch and leaving it open is not allowed.

**Which outcome does Section 9 give?** The choices are APPROVED, APPROVED WITH CONDITIONS, CHANGES REQUIRED and NOT APPROVED. Each condition is a specific pre-deployment action with an owner and deadline. Section 9 also says whether privacy review is required, through `/privacy-legal:pia-generation` if that plugin is installed, and ends with the sign-off.

**Is the document only a DRAFT for attorney review?** Then no certification gate applies.

**Is the certifier a non-lawyer?** The skill tells Claude to read `## Who's using this` in the plugin's CLAUDE.md. For the role Non-lawyer, it must ask whether an attorney has reviewed the AIA, and it may not continue without an explicit yes. The stated reason is that a certified AIA is the record the company relies on if a regulator or affected party asks how the use case was assessed.

**Was the answer no?** Claude is told to generate a one-page brief for the attorney: system, regulatory classification, risks, mitigations, residual risk, open questions and what to ask. Users without a lawyer are directed to their professional regulator's referral service.